To kick off a coding task, check on it, or redirect it while you have only a phone, install the Claude app, which is available for both iOS and Android. The app connects you to Claude Code work wherever it runs. Cloud sessions and projects live in the cloud, while Remote Control gives access to a Claude Code session on your own computer. iPad users download the iOS version of the Claude app.